**What's the order of operations for my pre-call code in `execute`? I need to know if it sees input before or after the safety checks.**

After them. In the beta browser toolset of Anthropic's Python and TypeScript SDKs, when your driver class overrides `execute`, the sequence is:

1. The SDK applies the checks you configured: the URL policy, the file policy, and `confirm`.
2. Your code above the parent's `execute` call runs.
3. The parent's `execute` runs.

Step 2 is allowed to change the input, and the SDK doesn't check the changed input again. If your hook swaps the destination of a `navigate` call, the URL policy never evaluates the new address. Validate changed values in the hook, and raise `ToolError` (throw it in TypeScript) to refuse the call.